After weeks of experimenting with different numbers for when Claude Code compacts her conversations, a data analyst no longer remembers where she started. She also once saved a size to her claude.ai account for cloud sessions and wants that gone too.

She doesn't need to look up the original figure. In a session on the model she wants to reset, she runs:

```text
/autocompact auto
```

The value `auto` brings the auto-compact window, the fill level of the context window at which Claude Code compacts, back to the one tuned for the current model. The same command is also how to clear the size saved to a claude.ai account for cloud sessions on the current model.

The reset concerns the model she is on, so for a second model with a saved size she switches with `/model` and runs the command again.